**Is the five-minute life of a Claude message thread guaranteed, and when does the clock start?**

Five minutes is a number to plan around, with no guarantee behind it. The count runs from the last response that the API stored for the thread. Message threads, a beta on the Claude Messages API that holds a conversation server-side between turns, are best-effort and short-lived, so a given thread might end before those 5 minutes are up.

In practice, a continue request sent even two minutes after the last reply can come back as a 404 with `thread_not_found`. Your code should respond by replaying the full conversation in a new create request. The API might also keep a thread longer, up to 1 hour, but that isn't something to rely on.